At Gwen's company, developer tools must start through an in-house launcher program. She administers Claude Code there and can make engineers start it that way. Her open question is the extra copies of itself that Claude Code starts for background work, which no person launches by hand.

The `CLAUDE_CODE_PROCESS_WRAPPER` environment variable exists for this case. Claude Code 2.1.208, released July 14, 2026, added it so that agent view and the background service honor a corporate launcher. They do so by running every Claude Code self-spawn, meaning each Claude Code process that Claude Code itself starts, through a required wrapper executable.

Gwen's launcher serves as that wrapper executable. She sets `CLAUDE_CODE_PROCESS_WRAPPER` on the machines she manages, and she uses `claude --version` to verify that each of them runs 2.1.208 or later, since earlier versions lack the variable.